**Sorting exercise: match each component to a Claude Platform credential**

A language-learning company has an organization in the Claude Console and four components to authenticate. Pick a credential for each, then read the answers.

1. An iOS app that sends a learner's sentences to Claude from the phone.
2. A script that reports on the organization through the Compliance API.
3. A third-party tool with a field that asks for a key, used to upload practice material through the Files API.
4. A proposal to reuse the key from component 2 for a Managed Agents job.

**Answers**

1. App Attest. It is the authentication method for iOS and macOS apps, and once the app is registered it can call Claude straight from the device. App Attest reaches Messages and token counting in one workspace.
2. An Admin API key. This kind of key works with the APIs that manage and report on an organization, and the Compliance API and the Admin API are both examples.
3. A Developer API key. Files belongs with Messages and Managed Agents among the APIs that call Claude, and the Developer API key is the kind that works with them. There is a further choice to make, because Developer API keys come in several types, among them personal keys and service account keys. A service account is a named identity in an organization that isn't a person.
4. The proposal fails. An Admin API key can't call Claude, so a Managed Agents job that authenticates with a key needs a Developer API key.